**Our pilot group loves Claude Code, but leadership wants numbers before rolling it out to more teams. Any way to get data for a slide deck rather than anecdotes?**

Use the Claude Code Analytics API, which supports exactly this kind of reporting. You can export its data to build executive dashboards and reports for management, and use its metrics to justify Claude Code adoption internally and make the case for expanding it.

For a leadership audience, you could pull sessions, commits and pull requests created using Claude Code, alongside estimated costs per Claude model. The endpoint is `/v1/organizations/usage_report/claude_code`, and it needs Admin API credentials. Each request covers a single day, so a report on the whole pilot means querying each date in turn.